**Agents in Slack at Ramp and Anthropic**

Slack comes up repeatedly in "Building for the model that doesn't exist yet," the Office Hours interview that Boris Cherny, creator of Claude Code at Anthropic, held with Ramp CTO Rahul Sengottuvelu and Ramp Staff Software Engineer Austin Ray.

For Inspect, Ramp's internal background agent, Slack is a common starting point. The agent is accessed on the web, but a lot of people begin by typing @Inspect in a conversation and asking it to investigate a problem, handle it, or put up a pull request. According to Ray, adoption spread mainly this way, since tagging the agent in a colleague's thread showed that colleague what it could do.

Ramp's On-call Assistant, which runs on Claude Code, reports its results in Slack. Ramp has a channel for every incident, and the assistant returns there with a root cause analysis that responders then interact with. Ray said it runs on every incident assigned to Ramp's engineers, covering customer support tickets that need an engineer as well as system-level incidents ("We're working on it," he noted), and that it had been running since late February or March.

Cherny replied that Anthropic has a bunch of really similar tools internally. He singled out Claude Tag, which he said sounds pretty similar to Inspect in a lot of ways: it is multiplayer, proactive and in Slack, and it has taken over a lot of special-purpose bots.

Asked whether Ramp saw the same thing, Sengottuvelu said it was seeing something similar: more Inspect sessions were coming from automations than from humans. A trigger, sometimes a scheduled time of day and sometimes an external system, kicks off a session, which sometimes notifies people in channels or by direct message.